`jwt.discovery_endpoints.oidc_discovery_url` is the response field from which you derive the issuer URL of an Idira Secure Workload Access (SWA) trust domain for Claude Workload Identity Federation. It appears when you request the trust domain from the Secrets Manager API:

```bash
curl -sS "https://acme.secretsmgr.cyberark.cloud/api/swa/trust-domains/prod.example.com" \
  -H "Authorization: Token token=\"$TOKEN\"" \
  -H "Accept: application/x.secretsmgr.v2+json"
```

Substitute your tenant subdomain for `acme` and your trust domain name for `prod.example.com`, and set `TOKEN` to a Secrets Manager access token. Strip the trailing `/.well-known/openid-configuration` from the field's value to get the issuer URL.